**`CitationEvent` (Anthropic Ruby SDK)**

`CitationEvent` is one of the event types in the streaming helpers of the Anthropic Ruby SDK, used with the `MessageStream` that `client.messages.stream` returns. It exposes two values: `event.citation` is a single `Citation`, and `event.snapshot` is an `Array[Citation]` that includes all of the citations accumulated so far.

```ruby
event.citation # Citation
event.snapshot # Array[Citation] including all of the accumulated citations so far
```